**Q: I assumed plugin hooks stay on my Mac when I use an SSH session in Claude Desktop. Is that still true?**

Not in current versions. Claude Desktop 7.37095.0 or later copies a plugin's `hooks` directory to the SSH host along with the rest of the plugin, and the hooks in that directory then run on the host. This includes plugins that users add themselves. It requires macOS or Linux on both the device and the host. In Claude Desktop 20.3155.0 or later, the hooks declared in the plugin's manifest also go to the host and run there. These hooks run as the SSH user, outside the sandbox, and nobody is asked first.